**An agent loop that always appends a user turn**

Some loops add a user message after every Claude API response. That habit fails when a response pauses while a server tool call has no result block yet: the request is rejected with `was found without a corresponding ... block`. Assuming the tool is still defined, delete the extra message so that the paused output, sent in the `assistant` role, is the last item in the request. The `stop_reason` that identifies this case is `pause_turn`.